Quillit is a product developed by Civicom that uses Claude to streamline the qualitative research process for market researchers. Anthropic's customer case study on Quillit names the Claude Platform as the product in use and lists Quillit as a small company in the professional services industry, located in North America. The people it serves do qualitative work such as in-depth interviews and focus groups.